Olek's Java backend reaches Claude through Vertex, and his network team wants that traffic sent to a different address. His code is also cluttered with branches that test each variant of a response type just to read a field that the variants have in common.

Two releases of the Anthropic Java SDK apply. Version 2.54.0 (2026-08-13) allowed overriding the base URL for Vertex, which handles the address change.

The clutter concerns unions, types that hold one of several variants. Version 2.53.0 (2026-08-07) had added accessors for properties shared across union variants, so a shared property can be read through such an accessor. Version 2.54.0 then added a typed discriminator enum accessor on discriminated unions, which exposes the value that identifies the variant as a typed enum. Upgrading to 2.54.0 or later gives him all three.